**Q: I made a fresh repo, installed the PR review crew from claude-quickstarts, opened a pull request, and nothing ran at all. Did I break something?**

Possibly not. The CI README of the pull request review crew (`pr-review-crew/` in anthropics/claude-quickstarts) reports this same behavior: in a brand new repository, GitHub started no pull request runs until a workflow had run once on a push. Its advice, if nothing starts after you install the crew, is to push any workflow first. It does not have to be the crew's own `review.yml`; the point is that some workflow has run once on a push in that repository.